A data engineer is moving a reporting pipeline to a new warehouse. The order matters: the tables must exist before the data loads, and the data must load before anyone rebuilds the reports. She worries that a plain list of jobs gives her AI assistant no sign of which ones have to wait.

Task dependencies in Saga — Project Tracker for AI Agents address this. The plugin, listed in the Claude marketplace, lets dependencies between tasks express sequencing, so the order is part of the tracked data. Its listing describes the feature as "Express sequencing with auto-block/unblock": tasks are blocked and unblocked automatically. In her migration, the load task would depend on the table-creation task, and the report task would depend on the load task. Saga then handles the blocking and unblocking, so she does not have to flip those states by hand.